**I run our Kubernetes platform but have no admin role in claude.ai. Can I stand up a Claude Enterprise MCP tunnel by myself?**

Not entirely, because the job is split between two people. Your half is the cluster: you deploy the tunnel stack using Helm, Argo CD, `kubectl apply`, or Kustomize, and you run the setup commands in bash or zsh. The other half happens in claude.ai, where someone with the Owner or Primary Owner role creates the tunnel and its tokens and passes the values to you. Line that person up before you begin.

These four deployment methods are the Kubernetes route. If the stack is going onto a Linux host and not a cluster, follow the Docker Compose setup for MCP tunnels instead.